# Questions and Answers: Dispatching and Filtering Zoom WebSocket Messages

These answers draw on the JavaScript examples in the WebSockets event reference of the Zoom plugin, a partner-built Claude plugin in Anthropic's knowledge-work-plugins repository.

**How does a message find its handler?** An object named `eventHandlers` maps event names such as `'meeting.started'` or `'recording.completed'` to functions. The listener parses each message and looks the name up:

```javascript
ws.on('message', (data) => {
  const event = JSON.parse(data);
  const handler = eventHandlers[event.event];
  
  if (handler) {
    handler(event.payload);
  } else {
    console.log(`Unhandled event: ${event.event}`);
  }
});
```

**What happens to an event with no handler?** The listener logs `Unhandled event:` followed by the event name.

**What can be done about excess volume?** The plugin suggests subscribing only to the events needed, dropping non-matching events inside the handler, or using multiple subscriptions so that different events are routed to different handlers.

**What does dropping events look like?** The filtering example limits meeting events to hosts named in an `allowedHosts` list. After parsing the message inside `ws.on('message')`, it runs this check:

```javascript
if (event.event.startsWith('meeting.') && 
    event.payload.object.host_id &&
    !allowedHosts.includes(getHostEmail(event.payload.object.host_id))) {
  return; // Skip this event
}

processEvent(event);
```

**Which events pass that filter?** Any event whose name does not begin with `meeting.` reaches `processEvent(event)`, as does a meeting event without a `host_id`. A meeting event also passes when `getHostEmail` returns an address that is on the allowed list.